**True or false: checking your understanding of the IP allowlist Admin API**

These statements concern the Claude Admin API's beta endpoints for reading and replacing an organization's IP allowlist, the address ranges admitted while the allowlist is on.

**1. One Enterprise Admin API key can manage the allowlists of several Claude Enterprise organizations.**
False. The primary owner creates the key in claude.ai, in one organization, and it reaches that organization's list alone.

**2. An Enterprise key that updates the list needs both `read:ip_allowlist` and `write:ip_allowlist`.**
False. `write:ip_allowlist` covers reading as well as replacing.

**3. A key with `read:org_audit` can see the ranges.**
True. That scope reads the list and other organization data. It doesn't allow replacing the list. `read:ip_allowlist` is the narrower option and reads only the list.

**4. A developer with an individual Claude Console account can call these endpoints right away.**
False. Setting up an organization comes first.

**5. The API rejects any write that would cut off your other systems.**
False. It verifies only that the address you are calling from stays on the list. Other offices, users and servers get no such check.

**6. That caller-address check also applies while the allowlist is off.**
False. It is made only while the allowlist is on.

**7. Every removal can be reversed by sending the range again.**
False. Once removed, a range that is over the allowlist limits can't be added back.